What did `/preferences/formatting.md` say before its latest correction? In a Claude Managed Agents memory store (public beta), that file is a memory, and its past states are kept as immutable snapshots called memory versions. Answering takes two steps in Python: find the ID of the snapshot you want with `memory_versions.list`, then pass it to `memory_versions.retrieve` and read `version.content`.

```python
history = client.beta.memory_stores.memory_versions.list(store.id, memory_id=mem.id)
for v in history:
    print(v.id, v.operation)

# version_id is one of the memver_... IDs printed above
version = client.beta.memory_stores.memory_versions.retrieve(
    version_id, memory_store_id=store.id
)
print(version.content)
```